**I'm the go-to Claude Code person on my team, and someone asked me about security and how data is handled. Can I just tell them what I think is true?**

Please don't. Anthropic's Claude Code champion kit, written for engineers in your role, says to refer questions about security and data handling to your organization's administrator. Your organization's deployment and data-handling policy is already configured, and champions should not improvise an answer about it. Tell your colleague that the administrator is the right person to ask. If they want something to read as well, the kit lists the Security and Data usage documentation as the follow-up resources for this question.